An email-sorting service runs on Claude Haiku 5.5 (`claude-haiku-5-5`). Its developer wants the API to try another model inside the same call whenever a message is declined, to avoid writing retry code.

That in-request retry is server-side fallback, a beta feature of the Claude API, and it doesn't work on Claude Haiku 5.5. Two routes remain for a refusal, the HTTP 200 response with `stop_reason` set to `refusal`. Client-side fallback, also in beta, is one setting on the SDK client, and each retry is another request. The alternative is a retry that the developer writes, which suits custom logic. For someone avoiding retry code, client-side fallback fits better. One cost detail applies as well. Fallback credit is what a hand-written retry redeems to avoid paying for a second cache write, and a refusal on Claude Haiku 5.5 has no such credit.